**Q: All my cleanup scripts log `id` from delete responses in the Anthropic Python SDK, and my webhook handler reads `data.id`. Do I need to change anything?**

Plan to, because both were deprecated in December 2026 in favor of fields named after the resource.

Version 2.21.0 (2026-12-14) added `skill_id`, `message_batch_id` and similar fields to delete responses, added `telemetry_destination_id` to the telemetry destination delete response, and deprecated `id` on them. Version 2.23.0 (2026-12-18) did the same for Claude Tag delete responses, and version 2.24.0 (2026-12-21) extended it to more delete responses.

For webhooks, version 2.21.0 added named resource IDs such as `session_id` to webhook event data and deprecated `data.id`. Switch your scripts to the resource-named field for each response or event.